**Interview practice: four questions on the Claude API PHP SDK, with model answers**

**"You loop over `$client->models->list()` with `foreach` and the loop variable isn't a model. Why?"**

A list call hands back a page object, and iterating a page produces more pages. To receive the items, call one of two methods on it. `pagingEachItem()` fetches all of them, and `getItems()` gives what the current page holds.

```php
foreach ($client->models->list()->pagingEachItem() as $model) {
    echo $model->id, "\n";
}
```

**"Given one of those IDs, how do you find the model's context window?"**

Pass it to `$client->models->retrieve($id)`, which fetches that single model, and read `maxInputTokens` from the result. That property is the context window.

**"A colleague searches for `withRawResponse()` and finds nothing. What do you tell them?"**

The PHP SDK has no such method. The HTTP response comes through the `->raw` accessor, as in `$client->messages->raw->create([...])`. A strong answer mentions the calling convention: `->raw` methods don't take named arguments. They take one array, with the usual camelCase names as keys, so the token limit is written `'maxTokens' => 1024`. Beta calls follow the same pattern through `$client->beta->messages->raw`, where `'betas'` is one more key in the array.

**"Does `->raw` cover every case where you need response headers?"**

It covers calls that succeed. If the call ends in an error, an exception is thrown, and the headers are on that exception's `$e->response`. Code that logs headers therefore needs both paths: one after the call returns and one in the `catch` block.